Every Monday, freelance developer Sofia refreshes all of her global tools with `npm update -g`. A colleague mentions running a newer Claude Code release than hers, even though her refresh ran that morning without errors.

Her routine is the wrong tool for this package. `npm update -g` respects the semver range, meaning the span of allowed version numbers, from the original install. It may therefore not move Claude Code to the newest release.

To upgrade an npm installation of Claude Code, she asks for the latest release explicitly, without `sudo`:

```bash
npm install -g @anthropic-ai/claude-code@latest
```

Afterward `claude --version` prints the installed version. One caution applies to shared setups: this in-place upgrade deletes the previous binary, so on network storage used by several machines it removes the file that sessions on other machines are still running.